One line is enough to obtain a Claude API client in Java when the credential lives outside the program. The line asks the Anthropic Java SDK to look at system properties and environment variables, and the SDK can also find a credential from a CLI sign-in or Workload Identity Federation. The call that does this is `AnthropicOkHttpClient.fromEnv()`, whose result is assigned to an `AnthropicClient`. Create that client only once per application, since its connection pool and thread pools are more efficient when shared between requests.

```java
AnthropicClient client = AnthropicOkHttpClient.fromEnv();
```